**My company is on Claude Enterprise. I was told the Admin API is Console-only, so we're out of luck, correct?**

That's mistaken: the Admin API serves Claude Console organizations and Claude Enterprise organizations alike. What you shouldn't assume is that the two share a role model.

A Claude Console organization has five organization-level roles: `user`, `claude_code_user`, `developer`, `billing` and `admin`. A Claude Enterprise organization has a different set, which includes owners and a primary owner. If you borrow a script written for a Console organization that assigns a role such as `developer`, check its role names against the Enterprise roles first. Much of the general Admin API guidance applies only to Console organizations, and Enterprise has its own samples for user management.